`maxIdleMs` is an option of the session tool runner for Claude Managed Agents (beta), the TypeScript SDK helper that executes allowed custom tool calls and sends their results. It governs the runner's idle timeout, and the value `0` disables that timeout. The option sits next to `tools` in the second argument:

```typescript
const runner = client.beta.sessions.events.toolRunner(session.id, {
  tools: [runTests], // built with betaZodTool
  maxIdleMs: 0,
});
```

With no idle timeout in effect, the application can end the runner explicitly by calling `runner.abort()`.